A workflow in Claude Cowork can be reduced to a single prompt for future runs by saving it as a Skill, which is a reusable instruction file for one kind of task. The method is to do the work as usual and, once it is finished, prompt Claude to make a skill out of it. Steps, templates and source locations get recorded by the built-in tool responsible for this job, named skill-creator.